A market-research assistant lets Claude search the web and write up competitor news. Every so often a response comes back unfinished, and the developer's code treats it as a failure and restarts the whole conversation.

Web search is a server tool, and a Claude Messages API request that uses server tools might return `pause_turn` in the response's `stop_reason` field. This value marks a paused response, and the conversation can be continued from it.

To continue, send a subsequent request that passes the paused response back as-is. The research assistant keeps its conversation history, adds the paused response without editing or trimming it, and calls the API again. Because the Messages API is stateless by default, that follow-up request carries the full history along with the paused response.